**How do I let my developers use fast mode in the Code tab of Claude Desktop?**

In Claude Desktop on third-party (3P), fast mode is offered per model through `inferenceModels`, the key that lists the models the picker offers. Write the model's entry as an object, keep the exact ID that your provider expects in `name`, and set `supportsFastMode` to `true`:

```json
{
  "inferenceModels": [
    { "name": "your-model-id", "supportsFastMode": true }
  ]
}
```

Replace `your-model-id` with your own model ID. The field lets users turn on fast mode for that model in Code sessions. To offer it on several models, set the field on each of their entries.